Some applications need particular fields from Claude in a JSON object, and a paragraph that mentions the right values somewhere does not serve them. Structured output with a guaranteed shape is one of the cases where tool use fits in the Claude API. The developer describes the required structure as a tool, and the piece that enforces the shape is the tool schema.